**Translating a Python sample to PHP, and a colleague is doing the C# port. Is `tool_choice` named the same everywhere?**

The casing changes by language. Python samples for the Claude Messages API write `tool_choice`. PHP and Java use `toolChoice`, while C# and Go use `ToolChoice`. All of these names refer to one parameter, which controls whether Claude calls your tools. Its value is an object with a `type` of `auto`, `any`, `tool` or `none`, and `tool` additionally needs the `name` of the tool:

```json
{ "type": "tool", "name": "get_weather" }
```

Mind the model while porting: `any` and `tool` return a 400 error on Claude Fable 5.2 and 5.1, Mythos 5.2 and 5.1, Opus 5.6 and 5.5, and Sonnet 5.6 and 5.5.